Storing only the text of an assistant reply and rebuilding the turn later breaks a requirement for custom request code on Claude Fable 5.2 and Claude Mythos 5.2. Each assistant turn has to return to the Claude API as it was received, all blocks present and in their original order. Earlier entries in `messages` can't be altered, moved, or deleted, so the list only gains new ones, while `system` and `tools` hold constant from start to finish. These habits are needed to avoid the 400 error from the prefix check.